Still on Claude Sonnet 4.6, a solo developer's agent closes bug reports for his browser extension. He wonders what the two later Sonnet versions changed.

Anthropic measured both steps on its SWE-bench Pro subset, where an agent works alone on a written task checked by tests, at default effort:

| Upgrade | Score | Cost per solved task |
| --- | --- | --- |
| Claude Sonnet 4.6 to Claude Sonnet 5 | 5 more points | 16% less |
| Claude Sonnet 5 to Claude Sonnet 5.5 | About 10 more points | 87% less |

Priced at Claude Sonnet 5's rates, the second saving is 85%. For most work, though, the Sonnet 5 to Sonnet 5.5 saving is up to 30%. He should follow the migration guide, then compare score and cost per solved task on his own bug reports.